A CAD technician notices an extra body in a freshly copied model, one that nobody drew and the original never contained.

Claude for Manufacturing's `adapt-prior-model.md` calls this foreign geometry and runs two integrity checks for it when adapting an existing model.

The first comes before any parameter changes. The new document's bodies and sketches, listed read-only, must match the prior model's list name for name. A copy is not empty, so the test is that it lists exactly what the prior model held. Anything else means the add-in is replaying an earlier script, so Claude is told to stop and ask the user to restart Fusion.

The second comes after the changes. The document must hold the same bodies and sketches by name, plus only what the step created. Anything else fails the step, and both lists are recorded.